Changing a word, adjusting a number, or altering the timing in an animation is possible when that animation is written as code. This is how Claude builds animations from a user's charts, text, shapes, and images, so all three kinds of detail stay editable. Anthropic calls the capability Claude Motion and offers it as generally available on Claude's Team and Enterprise plans.